**Two things called "marketplace"**

Someone who wants to look through plugins, connectors, partner products, and service partners on the web needs a website, while someone who wants Claude Code to install plugins from a catalog needs a plugin marketplace. The second kind is what `/plugin marketplace add` is for: a repository or directory that lists plugins. The first kind isn't added with that command. That browsing site lives at claude.com/marketplace and is named Claude Marketplace.